Someone who opens Claude Code and doesn't know what to ask first, or who wants to try an unfamiliar way of working, can borrow a ready-made prompt and adapt it. Anthropic collects such prompts, tagged by task and by role, in the Claude Code prompt library. The entries are meant to be copied and then changed: each is a starting point, not a script to send word for word. Selecting a prompt's title and reading **Why this works** shows the pattern behind it, which helps you write your own.